Kwame's integration logs only "400" when its request for the company's default Claude Code configuration fails, which leaves the helpdesk unable to tell one failure from another.

The detail is in the response body. `GET /v1/organizations/claude_code/managed_settings/rbac_group_default` has two specific error codes, and it reports them as the value of `error.details.error_code`:

- `cmek_feature_unsupported`, HTTP status 400
- `cmek_key_disabled`, HTTP status 400

Because both codes share the same status, Kwame's handler should read and log `error.details.error_code` instead of branching on the status alone. It also needs a fallback branch, since the endpoint can return the Claude API's general HTTP errors as well. A `404` comes back when the header `anthropic-beta: ce-claude-code-managed-settings-2026-10-06` is missing or the organization is not enabled for the beta. The Claude Code Managed Settings API serves Claude Enterprise organizations only.